**Can a single user profile cover my entire app for Enterprise Frontier Safeguards?**

*We have one product on Claude Platform with lots of customers. Is there a way to use just one user profile for Enterprise Frontier Safeguards across all of it?*

Yes, under two conditions. For Enterprise Frontier Safeguards (EFS) on Claude Platform, one user profile covers your whole application when you answer No to the question about your end users and you are the one holding the key and bucket. Both have to be true. When they are, you get that one profile approved for the whole application and send its ID with every request through the workspace that has EFS on. On a cloud platform, including Claude Platform on AWS, ask your account team before creating any user profiles.